Error handling alone will not reveal one compaction problem on Claude Opus 5.6: a conversation summary that ends early, or never appears, while the Claude API returns no error at all. The cause is a `max_tokens` value too small to hold the summary. This silent failure belongs to compaction at a token threshold, part of the compaction beta. The fix is to raise `max_tokens` to 16,000 or more on all requests that enable compaction, and to 64,000 or more with streaming when effort is `xhigh` or `max`.